**Q: Before my gateway moves a chat from Claude Opus 5.5 to Claude Sonnet 5.6, it strips out every thinking block so we don't pay for junk. Good idea?**

No, send the full history. Thinking blocks hold a model's earlier reasoning, and when a router, rollback or fallback moves a Messages API conversation to another model, the API drops the blocks that the target model can't read. It doesn't bill for the dropped blocks, so stripping those yourself saves nothing.

In your case, you're also discarding reasoning that would carry over. Claude Sonnet 5.6 receives reasoning from Claude Sonnet 5.5 or earlier, Claude Opus 5.5 or earlier, and Claude Haiku 5.5 or earlier. Reasoning from any model outside those three groups doesn't carry over to Claude Sonnet 5.6.